**Verifying the RDS certificate from Claude apps gateway**

With `sslmode=verify-full`, Claude apps gateway checks the Amazon RDS server certificate's chain and hostname, which requires a trust anchor inside the container image. The example AWS deployment (a working sample rather than a supported production setup) uses the bundle at `https://truststore.pki.rds.amazonaws.com/global/global-bundle.pem`. Fetch a fresh copy on each build, because AWS rotates it, and save it in the build context as `rds-global-bundle.pem`. If the Dockerfile is your own, copy the file in and point `NODE_EXTRA_CA_CERTS` at it:

```dockerfile
COPY rds-global-bundle.pem /etc/claude/rds-global-bundle.pem
ENV NODE_EXTRA_CA_CERTS=/etc/claude/rds-global-bundle.pem
```